A long session transcript can be slow to read when all you want is a recap of the steps an agent took and the results it turned up. On Claude Managed Agents (beta), the agent can be asked to produce that recap itself. Tell it to summarize its actions and its findings, and put that request where the agent's standing instructions live. This debugging technique amounts to adding logging instructions to the system prompt.